**Q: I stored an API key in a Claude Managed Agents vault, but when the agent prints the variable inside the sandbox it isn't my key. Did the save fail?**

A placeholder there is the expected behavior. In Claude Managed Agents, an API key stored in a vault as an `environment_variable` credential is substituted at egress, meaning the real value is swapped in as the request leaves the sandbox. Inside the sandbox, the agent and its commands see only a placeholder.

Printing the variable therefore tells you little about whether the key works. A better check is a test call to the service that the key belongs to. Make sure that service's host is reachable under the environment's networking setting, since the job's external hosts all have to be.